A host expecting streamed partial cards or a Session context block from the commerce-agents shopping agent will find neither on the Claude Agent SDK. Cards and other presentation payloads show up only after the turn, collected on the toolset and read from `result.ui`. The shopper's profile, saved memory and cart reach the model through the result of `get_preferences`, with two tool descriptions changed to explain that. Both are points where the Messages API runtime differs from `shopping_agent_sdk`.